Zero does not mean "unlimited" when you set the byte caps on tool blocks in a remote session transcript: the Compliance API answers `0` with 400 Bad Request. A Claude Enterprise organization that wants as much of each tool block as the server allows should pass `-1`, which yields roughly 1 MiB per string in place of the 10,000-byte default. The two caps on `GET /v1/compliance/apps/sessions/remote/{session_id}/messages` are named `tool_use_input_max_bytes` and `tool_result_max_bytes`.